**Ticking a box on a PDF form**

Forms such as a W-9 contain checkboxes as well as text boxes, for instance the "Individual" checkbox that the PDF Viewer plugin's example identifies as `c1_1`. A checkbox or radio button is set by giving either `true`/`false` or the option string as its value. That value goes in the `fields: [{name, value}, ...]` list passed to `fill_form`, the `interact` action used by the `/pdf-viewer:fill-form` command.